**Bedrock model IDs that contain a colon**

When calling Amazon Bedrock with cURL, a model ID with a colon in it needs cURL 8.9.0 or later, which signs that path correctly. Among Claude base model IDs, four include a colon, each ending in a date followed by `-v1:0`: `anthropic.claude-sonnet-4-5-20250929-v1:0`, `anthropic.claude-opus-4-1-20250805-v1:0`, `anthropic.claude-opus-4-5-20251101-v1:0` and `anthropic.claude-haiku-4-5-20251001-v1:0`. They belong, in order, to Claude Sonnet 4.5, Opus 4.1 and Opus 4.5, which are deprecated, and to Claude Haiku 4.5, which is not marked deprecated.